**Can we promise zero data retention to the customers of our Claude-based product?**

*We resell a product built on Claude, and users write their own prompts. Could we pass zero data retention along to them?*

Possibly. Some companies that build on Claude can offer zero data retention (ZDR) to their own customers, whom Anthropic calls "end customers," and only on certain models. Because your users write prompts, yours is a promptable offering, and two obligations come with that: you accept Anthropic's terms, and you check which of your end customers are eligible. The situation differs for a product whose users have no way to direct or prompt the model. A company with that kind of product should begin by finding out whether it needs the terms.